**Briefing: the agent battle at Code w/ Claude 2026 Tokyo**

The session page for the agent battle at Code w/ Claude 2026 Tokyo describes the event as a head-to-head agent build-off on a shared game harness, meaning one common game environment for every entrant's agent. Each participant builds an agent and submits runs. Scores and a live game feed stream to a leaderboard shown on the big screen, and the stated goal is to build the top-performing agent in the room. The page puts the challenge as a question: "Can you build the top-performing agent in the room?"

The agenda around the build-off divided its sessions among three tracks: a Founder stage, a Builder stage and workshops. All times were given in Japan Standard Time (JST). The day opened with check-in and breakfast at 08:30 and ended with a closing reception that ran until 18:00.

Outside the scheduled talks, demos and office hours were listed as running all day. The two worked differently. An attendee could drop by for a demo between sessions, while office hours had to be booked by signing up in advance.